A freelance backend engineer runs an automated refactoring tool over a client's repository. The tool must be able to edit the project, but one environment file in the top folder should come out unchanged.

Anthropic Sandbox Runtime (srt) covers this with two write settings. `filesystem.allowWrite` is an array of paths where writing is allowed; an empty array means no write access. `filesystem.denyWrite` blocks writing within those allowed paths and takes precedence over `allowWrite`. She opens the project and carves out the file:

```json
{
  "filesystem": {
    "allowWrite": ["."],
    "denyWrite": [".env"]
  }
}
```

Writes to `.env` are refused even though the current directory is allowed. The precedence is the opposite of the read settings, where `allowRead` wins over `denyRead`. For writes the deny has the last word, so listing the parent folder in `allowWrite` does not reopen the file.